**Can I add `"speed": "fast"` to every agent in our Claude Managed Agents setup, whatever model each one uses?**

Not to every one. The `speed` field turns on fast mode only for a model that has fast mode, so check each agent's model first. Where it is available, write the agent's `model` as an object rather than a bare ID string and add the field there:

```json
{"id": "claude-opus-5-5", "speed": "fast"}
```

This is the same object that carries `effort` and `inference_geo`. A per-session `model` override replaces the object in full, so include `speed` in the override as well when that session should run in fast mode.